A recipe-development studio has a wall display with two stale spots. Jobs that a chef renamed keep their old titles, and the line showing the latest check of the agent's draft never refreshes by itself.

Two Claude Managed Agents webhooks (beta) cover these spots. `session.updated` fires when session properties change, for example the name or the configuration, so it is the cue to refresh the title. `session.outcome_evaluation_ended` fires when outcome evaluation, the assessment of the agent's work, has completed for a single iteration.

That second event concerns one iteration only, so the display should not read it as the end of the whole job. Neither delivery contains the new title or the evaluation result, because webhooks carry only the event `type` and `id`. On either event the handler makes a `GET` call for the session and redraws from the response.